While tidying inactive users, the maker of a houseplant-care journal wonders how to learn that someone has deleted the Claude account they registered with. He sketches an endpoint that would wait for a message from Anthropic and close the journal automatically.

That endpoint would never be called. With Sign in with Claude, which is in beta, Anthropic doesn't notify the app when a user deletes their Claude account. What changes is that the person can no longer sign in with Claude afterward. The fate of the journal account in the product is the developer's own decision. He can drop the planned listener, decide how the product treats such accounts, and give every account another way to log in, so that a gardener who deletes their Claude account can still open their watering notes.